**Annotated shell session: an `org:admin` token that organization webhooks accept**

An admin of a Claude Console organization can call the organization webhooks endpoints with a short-lived access token that has the `org:admin` scope. Those endpoints set one condition: the token is scoped either to the default workspace or to no workspace. The session below uses the latest `ant` CLI to get a token with no workspace scope. Signing in this way requires the admin role.

```bash
ant profile list
unset ANTHROPIC_API_KEY

ant auth login --profile webhooks --scope "org:admin"
export ANTHROPIC_AUTH_TOKEN=$(ant auth print-credentials \
  --profile webhooks --access-token)
```

**`ant profile list`** marks the active profile with an asterisk. Note it, because the sign-in changes the active profile, including for other shells.

**`unset ANTHROPIC_API_KEY`** matters because the SDK and the CLI use the key, and not the token, while that variable is set.

**`--scope "org:admin"`** stands where the general admin sign-in has `--admin`. This is the first of two changes that the webhooks sign-in makes to get a token that isn't scoped to a workspace.

**`--profile webhooks`** is the second change. The webhooks sign-in gets a profile name of its own, and the same name goes in both `ant auth login` and `ant auth print-credentials`.

Since `org:admin` is the profile's only scope, it can't call Claude or run your usual commands. Switch back when the work is done, for example with `ant profile activate default`.

In a hand-written HTTP request, the token travels in the `Authorization` header:

```
Authorization: Bearer <credential>
```

An Admin API key uses that same form, and a key also works in the `x-api-key` header.